**`validate_asm.py`: running the ASM validator**

`validate_asm.py` is the script that the instrument-data-to-allotrope skill, in the bio-research plugin of anthropics/knowledge-work-plugins, uses to check Allotrope Simple Model (ASM) output for nesting issues. ASM groups related fields into nested documents, and the skill's Field Classification Guide points to this script for finding problems with that structure. The guide's command names the output file and passes a second file through the `--reference` flag:

```bash
python scripts/validate_asm.py output.json --reference known_good.json
```